**Will the duplicate overwrite my files?**

Kenji wants a duplicate of his Claude Code conversation to try a risky rewrite, and he worries that it will change the files open in his editor. He has a Git project and a plain scripts folder with no version control.

`/fork` copies the conversation into a background session, part of agent view (research preview). Except when the copy edits in place, Claude Code instructs it to create a worktree of its own, meaning a separate working copy, before making code changes. That covers the Git project, unless worktree isolation is turned off.

The scripts folder is different. Outside a git repository, only a copy moved out of a hook-created worktree gets the instruction. With no `WorktreeCreate` hook, the copy edits in place, so it would change Kenji's files there.